**Q: Our health checks on the Claude Code self-hosted runner are all green, yet it isn't picking up work. Shouldn't the health endpoint catch that?**

It won't. The runner serves `GET /healthz`, on port 8080 unless you change it with `--health-port`, and once startup is over it answers `200` as long as the process is alive. A probe against it therefore notices a dead process but passes a stuck one. To detect a runner that has stopped polling for work, set an alert on the `last_poll_age_seconds` series exposed at `/metrics`. Keep the `/healthz` probes for dead processes and use the metric for stalls. Self-hosted environments for Claude Code are in public beta on Team and Enterprise plans.